The 404 text `Local session not found.` in the Claude Compliance API refers to a session run on a user's machine and does not say why the read failed. It covers four cases:

- The ID is not a session in an organization that the key can read, including IDs belonging to another parent organization.
- The session never existed.
- Zero data retention is in effect for the session.
- All of the session's activity is older than the retention period that applies to the organization that ran it.